**Q: Hi! I'd like one of my Claude Code subagents to use an MCP server that my main chat doesn't have. Is there a way to hand it over to just that subagent?**

There is: add an `mcpServers` field to the subagent's YAML frontmatter. MCP (Model Context Protocol) servers listed there become available to the subagent even when the main conversation lacks them. The field is a list, and each item takes one of two forms. An inline definition spells out the server's configuration right in the agent file. A plain string names a server that is already configured in your session, for example:

```yaml
mcpServers:
  - github
```

Inline definitions in a project's agent file load only after you trust that file's folder.